With a large catalog of functions behind it, a city-services chatbot needs Claude to look up the right one on demand. The developer would also prefer not to edit date strings in her config whenever a release comes out.

The tool search tool, a server tool on Claude Platform with no beta header, handles the lookup. It comes as two search algorithms: `tool_search_tool_regex_20251119` for regex and `tool_search_tool_bm25_20251119` for BM25. They were released together, and neither supersedes the other, so she is choosing an algorithm and not a newer or older edition.

For the config, both accept an undated alias. Writing `tool_search_tool_regex` or `tool_search_tool_bm25` as the `type` resolves to the latest dated version. The alias follows the newest version, while the dated string names one specific version.